# Case study: planning the `tools` array for an agent with browser use

A team is building an operations agent on `claude-opus-5-6` through the Claude API. It has 60 custom tools plus the browser use toolset, and it enables tool search (available on Claude 4.5 and later models) so that Claude loads definitions on demand. The `defer_loading: true` flag holds a tool back from the context window until a search discovers it. The team decides, entry by entry, where the flag goes.

**The search tool.** The entry of type `tool_search_tool_bm25_20251119` gets no flag. The tool search tool itself must never be deferred, and the rule is the same for `tool_search_tool_regex_20251119`.

**The busiest tools.** Usage logs show that four tools handle most requests. A tool without `defer_loading` loads into context immediately, so leaving these four unflagged lets Claude call them without searching first. Four fits the recommended range of the 3–5 most frequently used tools.

**The remaining 56 custom tools.** Each definition gets `"defer_loading": true`.

**The browser use toolset.** `browser_toolset_20260801` is handled differently from an ordinary tool. The first draft put the flag directly on the toolset entry, and the API rejected the request. For this toolset, and for the computer use toolset `computer_toolset_20260801`, the setting is made per member tool inside the entry's `configs` object.

An engineer then proposed deferring only the rarely used browser members. That isn't allowed: `defer_loading` has to resolve to one value across all enabled members, because a toolset defers and expands as a unit. The real choice was between every enabled member in context from the start and every enabled member arriving at once on discovery. Browsing is occasional for this agent, so the team deferred them all.